Before recommending where his company's agent should run its code, a product manager wants examples of real companies and what they chose.

Anthropic's May 19, 2026 announcement of self-hosted sandboxes for Claude Managed Agents, then in public beta, named three customers, each paired with a sandbox provider. Amplitude was building Design Agent, an internal tool for on-brand production UI and marketing design, on Managed Agents and Cloudflare for tighter observability and control. Clay's GTM engineering agent, Sculptor, was described as building, testing and monitoring workflows autonomously on Managed Agents and Daytona. Rogo, an AI platform for institutional finance, was building an analyst agent on Managed Agents and Vercel Sandbox to handle its proprietary data securely. His comparison thus has one example each for Cloudflare, Daytona and Vercel, covering design, workflow engineering and financial analysis.